**Troubleshooting: Claude says "Couldn't reach the MCP server" and your access logs are empty**

*Symptom.* You add your MCP server as a connector on claude.ai, the connection fails with "Couldn't reach," and the server's access logs record no request.

*Likely cause.* claude.ai connectors run on Anthropic's infrastructure and contact your server across the public internet. Claude looks up the hostname and validates the answer before it sends anything. If even one resolved address isn't globally routable, Claude refuses the connection before an HTTP request leaves Anthropic's network, which is why nothing reaches your logs.

These DNS answers are rejected:

| The hostname resolves to | Range or note |
|---|---|
| A private address | `10.0.0.0/8`, `172.16.0.0/12`, `192.168.0.0/16` |
| A carrier-grade NAT address | `100.64.0.0/10` |
| A loopback or link-local address | Not globally routable |
| Public and non-public addresses together | One non-public address fails the whole set |

*Check.* Query DNS from a machine that is outside your own network:

```bash
dig +short your-server.example.com
```

A public DNS lookup service works as well. Read every line of the result, because each returned address has to be globally routable. An answer that lists a public address alongside `192.168.1.20` still fails.

*Fix.* Give the server an endpoint that the public internet can route to. A cloud host with a public IP does this, as does a public reverse proxy or a tunnel. After the change, repeat the lookup from outside and connect again in Claude.